**Fast mode and the Claude Code prompt cache**

Fast mode in Claude Code keeps a prompt cache that is separate from the one for standard speed. After you switch fast mode on or off, the next request cannot use content that the other speed cached. The first time you enable it in a conversation, everything in the conversation so far is billed as a cache write at fast mode pricing. Enabling fast mode at the start of a session keeps that charge small, because little history exists yet.